**Q: I'm adding PKCE to a Zoom app and figured the Zoom plugin for Claude would have a ready-made snippet in its oauth skill. It does, right?**

No. The Zoom plugin for Claude lives at `partner-built/zoom-plugin` in the `anthropics/knowledge-work-plugins` GitHub repository, and its oauth skill does include an example file for PKCE, `skills/oauth/examples/pkce-implementation.md`. That file holds no code of its own, so there is nothing in it to copy into a project. It works as a pointer: for implementation details it sends readers to the oauth skill's `concepts/oauth-flows.md` file and to Zoom's official samples, which it lists as repositories under the `zoom` organization on GitHub.